An estimate worked out on books that have not been reconciled is still a number a business owner will send to the IRS. To prevent that, Anthropic's small-business plugin (repository anthropics/knowledge-work-plugins) orders its tax workflow as books first, tax materials second. The skill that runs this sequence, `tax-prep`, tells Claude that no tax figure should be computed off unreconciled books, and it gives that prohibition as the whole reason for being built as a chain.